**Taking a hand-written custom tool loop to production**

A simple Python loop for Claude Managed Agents (beta) answers each custom tool call by its `evaluated_permission` and exits on an idle event unless calls are waiting:

```python
with client.beta.sessions.events.stream(session.id) as stream:
    for event in stream:
        if event.type == "agent.custom_tool_use":
            ...  # allow: run and send result; ask: confirm first
        elif event.type == "session.status_idle" and event.stop_reason.type != "requires_action":
            break
```

Such a loop doesn't survive a dropped stream or a restart, ignores confirmations for built-in and MCP tools, and runs a tool even when an interrupt or another client's denial closed the call mid-approval. Automatic reconnection is available in Python, TypeScript and Go through the SDK's tool runners.